**Q: My user clicked approve, the confirmation went through, and then my process crashed before the tool ran. Will the restarted Managed Agents client have to ask again?**

With the TypeScript reference custom tool loop for Claude Managed Agents, the earlier approval counts. The loop takes the first processed `user.tool_confirmation` event for a call as the decision, whoever sent it. That sender can be an earlier run of the same process, as in your crash, or a separate client working on the same session.

The same route is open to a script. One that can use an API key, a Claude API access token or a self-hosted worker's cloud credentials can send the confirmation for its own call and have it accepted. Keep those credentials away from scripts. The loop requires `@anthropic-ai/sdk` 1.19.0 or later.